**How many keys sign the Access Transparency log checkpoints, and since when?**

Anthropic's published key fingerprints table for the transparency log (beta) lists two:

| Key hash | Algorithm | Signing since | Status |
| --- | --- | --- | --- |
| `1dff5fe4` | `ecdsa_p256_sha256` | 2026-08-17 | Current signing key |
| `acf4766b` | `ml_dsa_65` | 2027-02-05 | Signs alongside `1dff5fe4` |

The key hash is the 4-byte selector, the first 4 bytes of the fingerprint, that matches a key to a checkpoint's signature line. The ECDSA P-256 key has signed since August 17, 2026. The ML-DSA-65 key joins it on February 5, 2027, after which checkpoints carry both signatures. A key hash only selects a key and is not an identity, so confirm keys by their full fingerprints.